`/v1/messages` is the applicable endpoint for the zero data retention (ZDR) eligibility of OpenTelemetry API tracing on Claude Platform. A span has no ZDR status of its own making; it has the same eligibility as the feature that produces it. Spans from Messages API requests to `/v1/messages` therefore follow that endpoint, with restrictions for Covered Models. Claude Managed Agents isn't eligible for zero data retention, so the spans from a Managed Agents session aren't either.